A homework-help app on the Claude Messages API gives good answers, but the bill is high and replies feel slow. The developer wants the current model to do less work per question.

The `effort` parameter fits this need. It governs how much thinking, tool calling, and self-verification the model does. Its default on the Messages API differs by model:

* Claude Opus 5.5 defaults to `medium`.
* Claude Sonnet 5.5 defaults to `high`.
* Claude Fable 5.2 defaults to `high`.

She should check her model's default before picking a level below it. On Claude Sonnet 5.5, `medium` is a step down, while on Claude Opus 5.5 it is already the default.

Lower effort usually costs less per task and is often faster. How much accuracy it gives up depends on both the task and the model, so she should grade a sample of real student questions at each level she considers.